**What's RFC 8707 doing in MCP auth?**

RFC 8707 defines Resource Indicators, and it is among the specifications that Model Context Protocol (MCP) authorization builds on. In the OAuth flow for HTTP-based transports, the MCP client sends a `resource` value twice: in the authorization URL that it opens in the browser, and again when it exchanges the authorization code. It gets back an access token for that MCP server.

If the authorization server rejects the `resource` value, possibly with the error `invalid_target`, register your server's URL exactly as clients send it, including the path and any trailing slash. The MCP server must also validate the token's audience, because a correctly signed token might be meant for another service.